Any quantity left without a price is still reported, along with the reason, and the source of the rates is named for the losses that are priced. In the same way, the share of downtime recorded as `Other` is called out as a separate finding and kept out of the rankings, of which there are two, one by minutes and one by frequency. Anthropic's Claude for Manufacturing plugin applies these rules to the Downtime and Priced losses parts of the morning-plant-pulse skill's Operations Command Center.